Halfway through a long agent run that rewrites report scripts for a dairy cooperative, the finance lead asks the developer to put a ceiling on what that run may spend. The run was started without one.

The run is a Claude Managed Agents session (beta), and the ceiling is a session budget. A budget can't be added after the session is created, so the running session cannot be given one. The fix applies to sessions created from now on. In the Anthropic Rust SDK, `.budget(...)` is chained onto `SessionCreateParams` before `create` is called, and the amount is in cents:

```rust
let cap = BetaMonetaryAmount::builder().amount("500").currency(BetaCurrency::Usd).build(); // $5
let params = SessionCreateParams::builder()
    .agent(&agent_id)
    .environment_id(&environment_id)
    .build()
    .budget(BetaManagedAgentsBudget::limit(cap));
let session = client.beta().sessions().create(params).await?;
```

`agent_id` and `environment_id` are the IDs of an agent and an environment created earlier.